**A pairing conversation about `token_lifetime_seconds` and file rotation**

**Junior:** Our service reaches the Claude API through Workload Identity Federation. A helper process writes the identity provider's JWT to `ANTHROPIC_IDENTITY_TOKEN_FILE`, and the federation rule has `token_lifetime_seconds` at 600. Does the helper need to write a new JWT every 600 seconds?

**Senior:** More often, if those JWTs have a `jti` claim, which makes each one good for a single exchange by default. The Anthropic SDK begins refreshing its cached access token early. The advisory refresh fires 120 seconds ahead of expiry, so for a 600-second token that is second 480.

**Junior:** Does the SDK notice when the file changes?

**Senior:** It rereads the file at every exchange, so rotation is picked up automatically. If it finds the JWT that it already spent, the exchange is rejected as `jti_reused`.

**Junior:** Is 600 seconds guaranteed?

**Senior:** It is only a ceiling, as the 3,600-second default would be. A JWT close to its expiry yields a shorter token, never below 60 seconds. Rotate well inside the lifetime that you actually get.

**Junior:** Suppose the token endpoint is unreachable at second 480.

**Senior:** The SDK keeps using the cached token, which is good for roughly 90 more seconds. At 30 seconds before expiry the refresh becomes mandatory, and a failed exchange then surfaces as an error because so little validity remains.

**Junior:** Could we switch off `check_jti` and skip the rotation work?

**Senior:** Only as a last resort, when the token source cannot rotate that often. The setting belongs to the issuer, so every rule on that issuer would lose replay protection, ours and everyone else's.